Starting with a letter, ending with a letter or number, and containing nothing but lowercase letters, numbers and hyphens: these are the character rules for a Claude Code plugin's identifier. Spaces and special characters are not permitted, and no two installed plugins may share the same value. Anthropic's plugin-dev manifest reference applies these requirements to the `name` field of the plugin manifest, `plugin.json`.

```json
{
  "name": "git-workflow-automation"
}
```